**A note to a new teammate about our two Claude clients**

Welcome aboard. You asked why the startup code for our C# service seems to create one Claude API client and then a second one from it. Here is the code in question, written with the Anthropic C# SDK:

```csharp
AnthropicClient client = new(new ClientOptions
{
    ExtraHeaders = new Dictionary<string, string> { ["anthropic-workspace-id"] = "wrkspc_..." },
});

var otherWorkspace = client.WithOptions(options => options with
{
    ExtraHeaders = new Dictionary<string, string> { ["anthropic-workspace-id"] = "wrkspc_other" },
});
```

The first object is our main client. `ExtraHeaders` is a setting on `ClientOptions` that accepts header names and values as a `Dictionary<string, string>`, and whatever is in it travels with all of that client's requests. We use it for a single header, `anthropic-workspace-id`.

The second object comes from `WithOptions`, which returns a copy with the changed options. Requests made through the copy send the copy's headers. Nothing happens to `client`: it goes on sending `wrkspc_...` exactly as before. To reach the second workspace, call the copy:

```csharp
var message = await otherWorkspace.Messages.Create(new MessageCreateParams
{
    Model = "claude-opus-5-6",
    MaxTokens = 1024,
    Messages = [new UserMessageParam { Content = "Hello" }],
});
```

So the choice of workspace is the choice of which variable you call `Messages.Create` on.

You may be tempted to simplify this by setting `ANTHROPIC_WORKSPACE_ID` in the deployment. Please don't. We authenticate with an API key, and in that mode the variable causes no header to be sent, which is why the ids are written into `ExtraHeaders`.